**`--model-base-url` for `claude-security`**

`--model-base-url` passes a base URL to `claude-security`, the Claude Security plugin's shell command. Add it to a sandboxed scan when `/status` in Claude Code shows a base URL row. For `Anthropic base URL`:

```bash
claude-security --provider anthropic --model-base-url https://models.example.com
```

Your credential can go to that host. For `Anthropic base URL`, export a credential that the host issued: `ANTHROPIC_AUTH_TOKEN` for a bearer token or `ANTHROPIC_API_KEY` for an API key. If the command refuses the URL, scan in a Claude Code session.